Late on a Friday, Ravi finishes a checkout feature for a small web shop. The code is messy, and he hasn't yet seen the feature work in the running app. He knows `/code-review` in Claude Code, which looks for correctness bugs in his branch's changes, but his two concerns are different.

Two neighboring Claude Code commands match them. For the mess, he types:

```text
/simplify
```

It reviews for cleanup only and applies its fixes. For proof that the feature behaves, he types:

```text
/verify
```

It runs his app to confirm that the change works. Because `/simplify` is limited to cleanup, Ravi still uses `/code-review` when he wants Claude to search for bugs, adding `--fix` if he wants those findings applied too.